**Choosing an authentication method by server type**

A stdio server gets its credentials through environment variables. An API service takes Bearer tokens. A complex auth flow calls for dynamic headers, which a helper script generates. A cloud service is paired with OAuth, the option rated easiest for users. This four-way matching for MCP (Model Context Protocol) servers in Claude Code plugins is the conclusion of "MCP Authentication Patterns", the authentication reference in the plugin-dev toolkit.